The authorization validation flow in the Authorization Patterns reference of the Zoom plugin for Claude (anthropics/knowledge-work-plugins) has four steps that run in a fixed order. Step 1 checks token validity. Step 2 validates the required scopes. Step 3 checks resource permissions. Step 4 executes the operation. The flow is an implementation pattern for a developer's own backend when building a Zoom integration, not a description of Zoom's internal authorization.